A scrum master sorting three new items has a feature that users requested, a piece of infrastructure work and a defect, and needs to decide how each should be filed. The Canopy build plan, a specification for a JIRA-like app in Anthropic's archived `riv2025-long-horizon-coding-agent-demo` repository, has an issue type for each.

The requested feature is a story: a user-facing feature or requirement, phrased as "As a user, I want X so that Y" and estimated in story points. The infrastructure work is a task: a technical work item, estimated in story points or time. The defect is a bug, often urgent or high priority, and shown in a red/terracotta color for visibility.

All three types can have sub-tasks, and all three link to a parent epic, the type for large work spanning multiple sprints.